For querying assets in an eSentire Atlas environment from Claude, there are tools called `list_assets` and `get_asset`. Vulnerabilities have a matching pair, `list_vulnerabilities` and `get_vulnerability`, while missing patches have a single tool, `list_missing_patches`. The plugin that supplies these five tools is atlasFindings, available on the Claude marketplace.